**Sign-in timeout in Claude Desktop with Claude for Government**

The sign-in timeout in Claude Desktop is about five minutes. During Claude for Government sign-in, which opens in the computer's default browser, the app waits roughly that long and then stops. The user sees sign-in time out, or the browser says that the code expired. The remedy is to start sign-in again, which issues a fresh code.